Policy-redraft, in the regulatory-legal plugin of anthropics/claude-for-legal, checks `## Matter workspaces` in the practice-level CLAUDE.md. If `Enabled` is `✗`, the default for in-house users, it uses practice-level context. If workspaces are enabled but no matter is active, Claude asks: "Which matter is this for? Run `/regulatory-legal:matter-workspace switch <slug>` or say `practice-level`." For an active matter, Claude loads its `matter.md` for context and overrides and writes outputs to `~/.claude/plugins/config/claude-for-legal/regulatory-legal/matters/<matter-slug>/`.